**Fitting Claude into a team's AWS workflows**

To bring Claude into existing AWS workflows, a team can call it through the Bedrock SDK. The organization's policies, logging, and access controls can be applied as well, a capability that Anthropic labels "Unified governance." Both features belong to Claude on Amazon Bedrock, the Claude API option in which AWS fully manages the models.